A placeholder in a user's practice profile should mean that the user chose to skip a question, never that the question scrolled past unanswered. To keep silent gaps out when Anthropic's `regulatory-legal` plugin is set up, Claude is directed to gather all skipped and placeholder answers into a list, offer the chance to complete them now, and hold off writing the configuration until the user responds. The requirement is set by the plugin's cold-start-interview skill in the `claude-for-legal` GitHub repository.